**Decision guide: which Claude Cowork control answers which rollout question**

Anthropic said on April 9, 2026 that early enterprise adopters of Claude Cowork, having seen it catch on in a single team, often wanted a broader rollout and then faced questions about access, spend and visibility. In Anthropic's view, admin teams need governance and visibility to deploy agents with these capabilities across an organization. That day it introduced four organization controls for company-wide deployment: role-based access controls for Enterprise, group spend limits, usage analytics and expanded OpenTelemetry observability.

**If the question is who gets access,** use role-based access controls, which require Claude Enterprise. Users are organized into groups by hand or via SCIM from an identity provider, and each group receives a custom role that sets which Claude capabilities its members can use. Claude Cowork can be switched on for particular teams first and adjusted as adoption grows.

**If the question is how to manage spend,** use group spend limits. Each team gets a budget in the admin console, and the admin can revise it after learning what that team needs.

**If the question is what is happening across teams,** use usage analytics. The admin dashboard tracks Claude Cowork sessions and active users over various date ranges.

**If the dashboard's view is not detailed enough,** turn to the Analytics API. It provides Claude Cowork activity per user, invocations of skills and connectors, and DAU/WAU/MAU (daily, weekly and monthly active users) next to the existing figures for Chat and Claude Code.